Order of arrival decides which answer stands when an organization replies to the same Safety Case more than once. Only the earliest reply counts with Anthropic, and the channel makes no difference: it may have been delivered as a file or submitted over HTTP. Teams that use both should settle on their finding before sending, because the rule covers file responses as well as the beta Safety Cases API.